When a service provider, a piece of content or an infringer is located outside US jurisdiction, a DMCA notice may be insufficient or the wrong instrument, since §512 is US federal law. The matter may call for a notice under the EU Digital Services Act (DSA), one under the UK Online Safety Act (OSA), or a local-regime instrument, as a replacement or alongside. Claude is instructed to flag this before any drafting by the `/ip-legal:takedown` skill of the ip-legal plugin in Anthropic's anthropics/claude-for-legal repository.